**Email reply: "Can we see fast mode adoption without building anything?"**

Hi Marisol,

Yes, our existing reporting can answer this. It already calls `/v1/organizations/usage_report/messages`, the Usage API within Anthropic's legacy Usage and Cost API. That endpoint reports our Claude Console organization's token consumption by model, workspace and service tier. It measures uncached input, cached input, cache creation and output tokens, and it tracks server-side tools such as web search.

Fast mode shows up there as a dimension called `speed`, which lets us monitor standard usage against fast usage. For fast mode alone, per model and per day over one week, I run:

```bash
curl "https://api.anthropic.com/v1/organizations/usage_report/messages?\
starting_at=2026-02-01T00:00:00Z&\
ending_at=2026-02-08T00:00:00Z&\
speeds[]=fast&\
group_by[]=model&\
bucket_width=1d" \
  -H "anthropic-version: 2026-10-21" \
  -H "x-api-key: $ANTHROPIC_ADMIN_KEY"
```

Adoption is a ratio, so you probably want both speeds in view. In that case I drop the `speeds[]=fast` filter and use `group_by[]` twice: `group_by[]=speed&group_by[]=model`. The report can also be grouped by API key, workspace, service tier, context window or data residency if you want another cut.

Tell me which time resolution suits your slide. The `bucket_width` parameter sets it: `1d` is meant for weekly or monthly reporting, `1h` would show the pattern within a day, and `1m` is for minute-level analysis.

Two cautions. The call needs Admin API credentials, and a key scoped to a single workspace won't work, so send requests through me. If this grows into a new integration, we should build it on the Usage and Cost Analytics API, which is in beta.

Kenji